Readers who want uptime data to keep can download the daily ranges and the monthly numbers, and those who prefer the earlier measure, derived from posted incidents, can still view it. Anthropic confirmed both points on December 11, 2026, when it announced that the Claude status page would move to calculating uptime from the share of requests that succeed. The incident-based figure stays on the page after that change.